A developer who supports her company's growth team likes to know what a package contains before anyone installs it. The team wants to look up rivals' ads from Claude, and she asks which address the add-on reaches and which pieces ship with it.

The "What's included" list for the Ad Library by Markifact plugin in the Claude marketplace shows three items. The first is a connector called Markifact, which connects to `api.markifact.com`. The other two are skills. One, `ad-library`, searches public ad libraries through Markifact for competitor ad research. The other, `getting-started`, is for onboarding or guidance on the plugin's workflow. Her inventory note for the plugin is therefore short: one connector pointing at `api.markifact.com`, plus the `ad-library` and `getting-started` skills.